Somebody in a plant's purchasing department already has the standard clause list and the approved supplier list, so there is no need to piece them together through questions. An ERP does not replace the second list, because it records who the vendors are but not what they are approved to supply. For these reasons Claude asks for both lists as documents, and when NetSuite or Infor M3 is live it reads the vendors from there and limits its question to approvals. These instructions belong to group 8 of the interview in the Claude for Manufacturing plugin's `onboarding` skill.